To decide whether a lookup worked, a shell script for a ski resort's snow-report bot searches the command's normal output for the word "error". The check never fires, and the script carries on after a failed call.

It is looking in the wrong place. When the Claude API returns an error, the `ant` CLI writes everything about it to stderr: first the method, URL and response status, then the response body. The dependable signal is the exit code, which is 1 for a failed API call.

```bash
if ! ant beta:agents retrieve --agent-id "$AGENT_ID" > agent.out 2> error.log; then
  cat error.log >&2
  exit 1
fi
```

The `if !` test reacts to the exit code, and redirecting stderr with `2>` saves the request line and the response body for later reading.